Whether a rule for a commerce agent should sit in a tool description, the prompt or a skill is answered, along with one model per conversation and the backend interface, by the skill `commerce-architecture`. How to keep the static prompt and the tool list byte-stable, and how to check that requests hit the cache, falls to `commerce-prompt-caching`. Both skills ship in the commerce-builder plugin for Claude Code, from Anthropic's anthropics/commerce-agents repository.